**Q: Putting together a hardening checklist for our bash tool integration with Claude. VM: done. What else goes on it?**

Four items sit on top of isolation for the Claude API's bash tool (`bash_20250124`), where your application runs the shell commands that Claude requests:

1. **Validation before execution.** Check each command against an allowlist of what is permitted. A blocklist misses any command its author didn't anticipate.
2. **Resource limits.** Cap the shell process's CPU, memory and disk, for example with `ulimit`.
3. **Logging.** Record every command together with its output so you can audit what ran.
4. **Redaction.** Strip credentials and other secrets from the output before it goes back to Claude.

Keep the virtual machine regardless. A simple allowlist check catches obvious mistakes but is not an enforcement boundary; isolation remains the real control.